**My first attempt at issuing a cert from our new CA didn't verify, so I tried again under another Secret name. Now there's `tunnel-ca` and `tunnel-ca-2`. Should I just wipe everything that looks CA-related when I tidy up? (Helm, Claude Enterprise MCP tunnel, our own CA and key.)**

No, check `certificates.caSecret` in your values first. Whichever Secret it names is the one in use and must stay, as must the `mcp-tunnel` Secret. If the value is `tunnel-ca-2`, then `tunnel-ca` is the unused leftover from the repeated step.

Delete the leftover during the final cleanup, after the tool-call test has passed and an Owner has revoked the old certificate authority (CA). That same step removes the old CA's Secret, by the name you recorded. Do both deletions in each cluster.